**Adaptive thinking and its token count**

With adaptive thinking on the Claude API, Claude's reasoning takes tokens, and those tokens can be counted by the developer. Counting is one of the skills taught in Anthropic's cookbook entry "Work with thinking blocks," which also shows how to use adaptive thinking and how to read and stream the reasoning. Thinking blocks, named in that title, are the means of reading what Claude reasoned.